**How to build a Go command with a tier flag for the Claude API**

This small tool takes a question and a `-tier` flag, then prints Claude's reply, using the Claude API Go SDK.

```go
package main

import (
    "context"
    "flag"
    "fmt"
    "log"

    "github.com/anthropics/anthropic-sdk-go/v2"
)

var tiers = map[string]anthropic.Model{
    "default": "claude-opus-5-6",
    "top":     "claude-fable-5-2",
    "sonnet":  "claude-sonnet-5-6",
    "haiku":   "claude-haiku-5-5",
}

func main() {
    tier := flag.String("tier", "default", "default, top, sonnet or haiku")
    flag.Parse()
    model, ok := tiers[*tier]
    if !ok {
        log.Fatal("unknown tier")
    }

    client := anthropic.NewClient()
    response, err := client.Messages.New(context.Background(), anthropic.MessageNewParams{
        Model:     model,
        MaxTokens: 16000,
        Messages: []anthropic.MessageParam{
            anthropic.NewUserMessage(anthropic.NewTextBlock(flag.Arg(0))),
        },
    })
    if err != nil {
        log.Fatal(err)
    }
    for _, block := range response.Content {
        switch variant := block.AsAny().(type) {
        case anthropic.TextBlock:
            fmt.Println(variant.Text)
        }
    }
}
```

**Step 1: map tiers to ids.** The map's values are ordinary string literals. That compiles because `anthropic.Model` is an alias for `string`, so no typed constant is involved. With no flag the tool uses Claude Opus 5.6, the recommended default. The `top` tier selects Fable, the most powerful model. The last two entries are the cheaper choices, and both come from the current generation, as a cheaper tier should.

**Step 2: wrap the question.** The `Messages` field is a slice, `[]anthropic.MessageParam`. The command-line text goes into `anthropic.NewTextBlock`, and that block goes into `anthropic.NewUserMessage` to form a user turn.

**Step 3: print the answer.** Output arrives as a series of blocks in `response.Content`. Calling `block.AsAny()` reveals what concrete type each block has, and the type switch prints the `Text` of every `anthropic.TextBlock`. Blocks of other types match no case and are passed over.